To show organizations what recently shipped Claude changes meant for their admins and their users, Anthropic scheduled a live retrospective led by its product team. The listed slot ran 45 minutes, starting at 2:00 PM PT and ending at 2:45 PM PT on Oct 22, 2026. Anthropic named this webinar "Claude Rearview Roadmap Review: October 2026".